The monitoring collector at an architecture firm expects a token that has to be fetched by a program, and the IT lead, Tomás, has nowhere proper to put it, since static headers must not hold credentials.

Claude Desktop on 3P (third-party deployments) offers `otlpHeadersHelper`, "OTLP headers helper script", since version 1.30096.1. Its value is the full path to a script. The app runs the script with no arguments, and the script prints collector headers as JSON:

```json
{"Authorization": "Bearer …"}
```

These headers take priority over `otlpHeaders` and `otlpAuthMode`.

How Tomás delivers the path matters. Set in an MDM profile, the local configuration file or the Enterprise Admin Console, it needs no approval. Delivered by a bootstrap server, it applies only after the user approves it, unless machine-scoped device management set that server's address. The `trustBootstrapDelivery` key overrides that default.